An engineer at a university library is connecting Claude to the catalog tools. An administrator sent him the connection's ID and hostname over chat, and he retyped them into his config by hand. He expects the installer to complain if he mistyped the hostname.

The setup component of an MCP tunnel in Claude Enterprise can't detect a wrong domain, so a person has to make this check. The engineer asks an Owner (someone with the Owner or Primary Owner role) to compare his values with the tunnel's page in claude.ai.

Two values need comparing: the tunnel ID, which begins with `tnl_`, and the domain, which looks like `abc123.tunnel.anthropic.com`. In a Helm deployment both are in `values.yaml`, as `tunnel.id` and `tunnel.domain`. A Docker Compose deployment keeps them in `.env`.